An organization-owned plugin that lives in a `manual` marketplace can receive a fresh build without being created again. In the Claude Enterprise Plugins API, you send the files in `files[]` and any notes in `release_notes`, the same two fields used to create a plugin, with a key that holds the `write:plugins` scope. Plugins that members own are out of reach and produce a `403`. The endpoint for this job is `POST /v1/organizations/plugins/{plugin_id}/versions`.